Fixing the harness is the remedy that `/claude-api hillclimb` assigns to harness/infra failures, the eval cases of a Claude-powered app that were lost to infrastructure. Two interim measures apply while the repair is pending. Cases that errored are excluded from the denominator of the score. Cases that the harness scored as zero for infrastructure reasons, known as scored-in zeros, need a handling rule, and that rule must be decided before any scores are compared.